**Redirect URIs of the Claude for Office Entra application**

Claude for Office, Anthropic's Microsoft Entra application for the Claude for M365 add-ins, has three redirect URIs. None of them receives a Microsoft access token in the URL.

| Redirect URI | Platform | Purpose |
| - | - | - |
| `https://pivot.claude.ai/auth/callback` | Web | Admin consent confirmation page; reused by Google sign-in for Vertex AI |
| `https://pivot.claude.ai/msal-redirect.html` | Single-page application | Microsoft Authentication Library (MSAL) response bridge for Office on the web, where the host cannot broker tokens natively |
| `brk-multihub://pivot.claude.ai` | Single-page application | Nested App Authentication broker on Office desktop and Mac |